A person who asks for a slide deck or a spreadsheet on claude.ai has nothing to install or configure beforehand. Document creation there draws on Skills that Anthropic has already supplied and that are active for this kind of work. These are the pre-built Agent Skills, one of two kinds that claude.ai supports, with user-made custom Skills being the other.